Deciding when to use Chat, Claude Cowork, the Claude Microsoft 365 add-ins, or Claude Platform is the job of a product matrix that Anthropic prepared for legal teams. That matrix sits alongside a three-phase adoption plan, coverage of each Claude product, and descriptions of connectors and practice-area plugins purpose-built for legal work. All of it belongs to Anthropic's deployment guide for the legal industry, introduced in May 2026.